# Reading the timestamps: two clocks on every Message Batch

A batch object from the Message Batches API, which processes Messages requests asynchronously, carries several time fields. This excerpt comes from a batch that has not ended:

```json
{
  "ended_at": null,
  "created_at": "2024-09-24T18:37:24.100435Z",
  "expires_at": "2024-09-25T18:37:24.100435Z"
}
```

**The processing clock: 24 hours.** Here `expires_at` falls one day after `created_at`. Many batches finish sooner, with the real duration set by batch size, current demand and your request volume. A batch may also expire before it completes. Extended output (beta), which allows batch responses of up to 300,000 tokens, puts pressure on this clock, since a single response of that length can take over an hour.

**The download clock: 29 days.** This one starts at `created_at`, and `ended_at` plays no part in it. For the batch above, the window closes on 2024-10-23, whether processing took twenty minutes or twenty hours. Results are unavailable for download afterward, and they follow Anthropic's data retention policy.

**Using the clocks to troubleshoot.** If results are missing, compare today's date with `created_at` and confirm that fewer than 29 days have gone by. When the date is in range, four other checks remain. Confirm that nobody canceled the batch. Look for a duplicated `custom_id`, the identifier that must be unique for each request in a batch. Verify that all requests use supported models. Measure the total request size against the 256 MB limit, which can produce a 413 `request_too_large` error when exceeded.